Command-line work is the full scope of a Claude bash tool session. The tool lets Claude request shell commands, which the developer's application runs in its own bash process and answers with a `tool_result` block. GUI applications, meaning programs operated through a graphical user interface, are not supported in that session. Commands such as `df -h && free -m` or `ps aux | grep python` fit within it.